**Our OTLP gateway sits under a subpath: traces land at `https://gateway.example.com/otlp/v1/traces`. What exactly goes in the endpoint box of a Claude telemetry destination?**

In **OTLP endpoint URL**, enter the base URL and stop before the traces path:

```
https://gateway.example.com/otlp
```

A path prefix such as `/otlp` is allowed. Leave `/v1/traces` off, because the Claude API appends it when it sends OpenTelemetry spans, which produces the address that your gateway expects.

Two more rules apply to this field of the Claude Console form. The URL must be HTTPS, and it must use a hostname, not an IP address. Also check whether the destination has a **Traces endpoint URL** set, because the API uses that URL instead when one is present.